**Long meeting notes that get turned away**

Short requests from Sofia's meeting-notes MCP App go through to Claude, but long transcripts with big blank gaps and space-padded columns sometimes don't. She wants to know what to trim.

Claude can refuse a message sent with `app.sendMessage` from an MCP App if it breaks a length or character rule. Three limits apply to her case:

- **Length:** at most 8,000 characters, counted across all `text` blocks, plus one for each block after the first. A message with three blocks counts two extra characters.
- **Line breaks:** at most three consecutive line breaks.
- **Spaces and tabs:** at most 64 consecutive spaces or tabs.

Splitting a transcript into several blocks doesn't raise the limit, since the blocks are counted together. Before calling `app.sendMessage`, Sofia's view script collapses the blank gaps, shortens the padding, and checks the total count.